**How can a Zoom App tell when the person using it gets a new role, mutes, or turns their camera on?**

Two Zoom Apps SDK events concern the current user, according to the events reference in the partner-built Zoom plugin for Claude. `onMyUserContextChange` fires when the user's context changes, such as role, name or mute status, and provides `role` and `screenName`. `onMyMediaChange` fires when the user's audio or video status changes. It provides `audio`, shaped as `{ muted: true/false }`, and `video`, shaped as `{ started: true/false }`.

```javascript
zoomSdk.addEventListener('onMyUserContextChange', (event) => {
  const { role, screenName } = event;
});

zoomSdk.addEventListener('onMyMediaChange', (event) => {
  const { audio, video } = event;
});
```

List both names in the `capabilities` array of `zoomSdk.config()` and subscribe after that call succeeds.